**Q: Which hosts can `validate-plugins` clone from, how long does it wait, and can it use our npm mirror?**

Three inputs of the `validate-plugins` action in anthropics/claude-plugins-community answer these. `allowed-hosts` is the SSRF allowlist for clone hosts, and its default is `github.com gitlab.com bitbucket.org`. Before any clone, the URL host is checked against that list, and bare IP addresses are always rejected. `external-timeout-secs` sets the timeout for cloning and validating each external plugin, with a default of `120` seconds per plugin. `npm-registry` optionally points the action at an internal npm mirror and defaults to `""`.